**Our Page gets a pile of comments every week and I'm the only one answering them. Can the Facebook Posts Skills plugin for Claude help me sort them and write back?**

It can help with both the sorting and the drafting. Facebook Posts Skills - Automations.app, a plugin in the Claude marketplace, includes a skill named facebook-post-community-response-triage. You supply comments from organic posts on a Facebook Page you own, and the skill triages them and drafts replies. Those replies are meant to be human-reviewed and privacy-respecting, so you still read them before anything goes out. The skill is scoped to organic Page posts only. It does not cover Ads or Reels, and it does not handle publishing.